A grant-writing assistant finishes long proposals across more than one request. During one follow-up request, the network cut out, and the developer isn't sure whether to restart the whole proposal or build some new prompt from the pieces.

The app's requests enable Resumable Messages, a beta feature of the Claude Messages API. With it, a stream that reaches `max_tokens` or the server timeout may include a resumption token in its `message_delta` event, and a later request sends that token to resume the stream. The follow-up that failed was such a request.

The rule for this case is short: if a stream fails on a request that sent a resumption token, send that request again with the same token. The assistant should therefore keep both the resuming request and its token on hand, so that it can repeat the call after a failure.